`claude.fileId`, `Office.AutoShowTaskpaneWithDocument`, and, in Word, `claude.trackingSwitchedOn` are the values that Claude for M365 writes into an Excel, PowerPoint, or Word document apart from the edits a user asks Claude to make. None of them holds user information or conversation content. Office stores them in the file together with a reference to the add-in, so they travel with the document if it is shared, and the file shows that the add-in was used with it.